Aisha, a backend developer, edits her team's approval rules and types an exclamation-mark item bare, with no quotation marks. After the merge, the whole file is refused, although the rest of it is unchanged.

Claude Approvals refuses a policy file that has an unquoted `!` item, so she has to quote every one in `.claude/approvals.yml`. The kind of quote depends on where the item sits:

* **Outside a condition**, each `!` item takes double quotes, as in `"!"`.
* **Inside a condition**, such as the value of an `if` key, the item takes single quotes. The condition itself is already wrapped in double quotes.

Aisha searches the file for `!`, quotes each item according to its position, and merges the fix into the default branch, where Approvals reads policy files.